Does the skill fire on expected user queries? Is the content useful for the tasks it targets? Is any information repeated across files? Do the reference files load when needed? A Claude Code plugin skill passes testing when the answers are yes, yes, no and yes. These questions restate the "Testing" checks in the skill-development skill of Anthropic's plugin-dev toolkit.